# Change request: turn on page scripts for the inventory agent

**Request.** The inventory agent uses the beta browser toolset class in the Claude Python SDK. The team wants `javascript_exec` to read values from a supplier portal and `file_upload` to submit order sheets. Both members are off by default.

**Proposed constructor.** `MyBrowser` is the team's driver class and implements both members. `make_confirm()` returns the approval callable, and `url_policy` checks the URL of each `navigate` call.

```python
from anthropic.tools.browser import BetaLocalFilePolicy

browser = MyBrowser(
    backend,
    configs={"javascript_exec": {"enabled": True}, "file_upload": {"enabled": True}},
    confirm=make_confirm(),
    url_policy=url_policy,
    file_policy=BetaLocalFilePolicy(
        upload_roots=["/task/uploads"],
        download_dir="/task/downloads",
        expose_download_paths=False,
    ),
)
```

**Reviewer conditions.**

1. *Keep `confirm`.* Enabling either member without a `confirm` callable makes the constructor raise a configuration error.
2. *Keep `file_policy`.* `file_upload` needs it in addition to `confirm`. `BetaLocalFilePolicy` checks paths on the filesystem of the process that runs the SDK, so it protects only a browser that shares that filesystem.
3. *Ship egress rules first.* A script can send the page's content to any address that the browser can reach. `javascript_exec` must not be enabled until egress rules restrict outbound connections to the hosts this task needs.
4. *Refuse `javascript:` URLs.* A `navigate` call with such a URL executes script in the current page, and `confirm` receives it as a plain `navigate`. The driver must refuse these URLs. A URL policy that rejects them does so before `confirm` runs.

**Note on condition 4.** It applies to the agent already in service. A `javascript:` navigation runs script even while `javascript_exec` is off, so this condition stands whether or not the request is approved.